**Q: An org-level @Claude skill is irrelevant to my channel. How do I turn it off from the channel's scope?**

You can't do it from there. A child agent scope, such as the overlay bound to your Slack channel, cannot remove a skill, plugin or instruction that a parent provides. The `config-guide` skill of the claude-tag-troubleshoot plugin gives the reason: union and concatenation only add. Skills and plugins combine as a union along the chain of channel agent scope, workspace agent scope and org-level agent, so a child can extend the set but never subtract from it. Custom instructions are concatenated, so a child's text is appended after its parents' text and does not replace it. While the org-level agent provides that skill, your channel inherits it.